**Speaker notes: a five-minute talk introducing the Claude Code Analytics API to platform engineers**

*Slide 1: the gap.* Open with the two monitoring options that the room already knows. The Analytics dashboard in the Claude Console is basic. The OpenTelemetry integration is complex. The Claude Code Analytics API occupies the space between them: it gives more detail than the dashboard and spares you the complexity of OpenTelemetry.

*Slide 2: can we call it?* Yes. It belongs to the Admin API on the Claude API, and a company with a Claude Console organization can use the Admin API with that organization. We have one. The call needs Admin API credentials.

*Slide 3: what comes back.* Walk through the three families of daily aggregated numbers:

- Productivity: sessions, lines of code added, lines removed, commits and pull requests created with Claude Code.
- Tool decisions: how often actions from the Edit, MultiEdit, Write and NotebookEdit tools were accepted or rejected.
- Consumption: token usage and cost, split by Claude model. Say aloud that the costs are estimates.

*Slide 4: what we would do with it.* The purpose is to monitor, analyze and optimize how our organization adopts Claude Code. Give one example per use. For productivity analysis, chart commits over a sprint. For tool usage, compare the acceptance rate of Write with that of Edit. For cost analysis, see which model accounts for most tokens. For custom reporting, export the data to a dashboard for executives and management teams. For usage justification, bring the metrics to the meeting where we argue for extending Claude Code to more teams.

*Slide 5: the ask.* Two volunteers to build the first export from `/v1/organizations/usage_report/claude_code`.